Answering questions well and following instructions are not abilities that pretraining alone gives Claude. Additional training separates the pretrained model from the more helpful, more capable version that developers reach through the API. As described in the evaluation set of the Claude Cookbook RAG (retrieval augmented generation) guide dated July 2, 2024, that training consisted of fine-tuning and reinforcement learning from human feedback, abbreviated RLHF.